**There's a big cost row where the project is `null`. Is my report broken?**

A `null` project is expected: it marks usage that has no project. Usage and Cost Analytics API reports by project and project tag place some cost there even when your people do work in projects. Two examples are part of the cost of each claude.ai Research run, and most usage from before reporting by project was available to your organization.

So a report for a period before that point can show most of its cost under no project. If you charge departments from these numbers, decide beforehand how to handle the unassigned row. Reporting by project and project tag (a label such as `cost_code` on a claude.ai project) is in beta, for Claude Enterprise organizations with access to project tags.